**How to read the Claude marketplace listing for MCP Instana Server**

Someone who finds MCP Instana Server in the Claude marketplace can answer four questions from its page on claude.com. These steps show where each answer is.

1. **Confirm what kind of item it is.** MCP Instana Server is listed among the marketplace's plugins, which the address reflects: https://claude.com/marketplace/plugins/mcp-instana-server.

2. **Check the developer tier.** The tier shown is Verified. A plugin with this label comes from a developer whose identity has been verified by Anthropic. The explanation next to the label is about developer identity, and it is followed by the words "Learn more."

3. **Find out who built it.** The "Made by" line names the MCP Instana Team. Reading this line together with the tier separates two roles: the MCP Instana Team made the plugin, and Anthropic does the identity verification behind the Verified label.

4. **Read what it is for.** The description is "MCP Instana Server for Observability." The same sentence appears twice on the page, once beneath the plugin's name and once after the developer details.

A reader who then wants the plugin can follow the "Add to Claude" link, which is marked as opening in a new tab.